Fiverr's MCP, listed in the Claude marketplace on claude.com, supports both searching for freelancers and evaluating them. Users can search talents by skill or by project type. For the freelancers who turn up, they can check ratings, read reviews, and browse gigs and pricing. All of this can be done before the user commits to a hire.